**The Claude Code CLI refreshes its token itself, so one login on my CI host is permanent, right?**

No. The automatic refresh covers only the short-lived claude.ai access token. Behind it sits a refresh-token grant, which is what lets the CLI obtain new access tokens, and that grant is capped at 30 days from the initial login. Refreshing access tokens along the way doesn't move the cap.

On a long-lived CI host that runs `claude -p ... --environment` or `claude -p ... --cloud`, someone has to re-run `claude auth login` interactively before the login's earliest end date. This applies to hosts that test self-hosted environments, the public beta on Team and Enterprise plans in which cloud sessions run on a runner image you maintain.